**Database MCP servers in claude-automation-recommender**

For data backends, the `claude-automation-recommender` skill in Anthropic's claude-code-setup plugin chooses an MCP server according to what the project uses:

| Project uses | MCP server | Offers |
|---|---|---|
| Supabase | Supabase MCP | Direct database operations |
| Convex | Convex MCP | Live deployment introspection, running queries and mutations, managing env vars and logs |
| PostgreSQL or MySQL | Database MCP | Query and schema tools |